**Q: How do I make Web Search call my MCP server's tool instead of the provider's search?**

In Claude Desktop on third-party (3P), version 20.24353.0 or later, add this to your remote server's entry in `managedMcpServers`, replacing `search_web` with your tool's own name:

```json
"replacesBuiltinTools": { "WebSearch": "search_web" }
```

Your tool gets the search terms in an argument named `query`, so it must accept that argument.

Two settings turn Web Search off in this setup: listing `"WebSearch"` in `disabledBuiltinTools`, and also configuring the built-in web search (the bundled `websearch` server). Devices on versions earlier than 20.24353.0 keep searching through your inference provider.